An IT administrator may need a computer where Claude Desktop loads none of its installed desktop extensions (local MCP servers) and accepts no new ones, regardless of who signs in. A device key handles this: a setting placed by a device management tool in a macOS configuration profile or under `HKEY_LOCAL_MACHINE` in the Windows registry. The key that stops existing extensions from loading and blocks new installs is `isDesktopExtensionEnabled`, with the value `false`.